**Q: A held-back version of our Claude Enterprise plugin finished its scan with `warn`. I take it only `pass` gets through, and someone has to approve it?**

Both assumptions are off. While content scanning is on, a waiting version (stored, but not yet served) is served only when its `content_scan` reads `completed` with either `pass` or `warn`. After that it is normally served without anyone choosing it.

Serving still isn't certain. A waiting version might never be served, for example when its scan fails or when an upload cancels the wait. For that reason, a Plugins API integration should not poll for `latest_version_id` and `served_version_id` to match, since the two might stay different.